Add now, respell, or skip: these are the options a user sees after asking for ads from a brand that QuickDesign has not indexed. Adding is marked as recommended and means researching the brand's Facebook page, registering it and scraping a first batch of ads in about 10 seconds. Respelling runs the search again with variants, and skipping means choosing another brand or aborting. Claude puts this menu to the user with `AskUserQuestion`, as the QuickDesign skill's Spy Brands rule directs.